The optimize-campaign component of the Realize Plugin for Claude diagnoses a Realize campaign that is underperforming or that had a discrete performance event, and it prescribes fixes. It first walks through 5 mandatory pre-checks and then routes the case. When something broke on a specific date, the route it takes is the one the plugin's listing calls RCA.